The IDC Business Value Solution Brief for Claude Code, an Anthropic-sponsored study of four U.S. organizations, put a dollar figure on the time that developers saved with Claude Code. IDC estimated that this time was worth $49.6 million in developer staff-time value per organization per year. The estimate was based on an average of 1,063 developers per organization.